An administrator named Gideon is asked to let an AI agent run on a build server at 02:00 with nobody watching. He wants to know what stops it from doing things it shouldn't, looping all night or running up a bill.

The Claude Agent SDK bounds an unattended agent with four options, named here as in Python. `tools` and `allowed_tools` decide what exists for the agent and what runs unprompted. `max_turns` caps the loop, and `max_budget_usd` caps the spend. With all four set, a scheduled run can only misbehave within limits Gideon chose.

The Claude Cookbook's scheduled repository reviewer applies this to a read-only review agent running under `permission_mode="dontAsk"`. In its script, `scheduled_review.py`, a run that exceeds a bound prints a `REVIEW-RUN-INCOMPLETE` line, such as one with `subtype=error_max_turns`, and exits 1, which Gideon can alert on.